**How to apply Sunset Boulevard's colors and fonts to a slide**

Sunset Boulevard is a theme defined in the theme-factory skill of Anthropic's anthropics/skills GitHub repository. Each of its four colors has an assigned role, and it names one font for headers and another for body text. The steps below follow those assignments for a single presentation slide.

1. Start with the background. Warm Sand, `#e9c46a`, is the color that the theme reserves for backgrounds and for highlighting, so it can fill the slide or mark a phrase that should stand out.
2. Choose the text color next. Deep Purple, `#264653`, is the theme's color for text and dark contrast.
3. Set the slide title in DejaVu Serif Bold, the header font.
4. Put the bullet points and paragraphs in DejaVu Sans, the body font.
5. Add the main accent in Burnt Orange, `#e76f51`, which is the primary accent color.
6. Where a second accent is needed, use Coral, `#f4a261`, the secondary warm accent.

The ranking of the two accents matters when only one is wanted: Burnt Orange is primary and Coral is secondary. Warm Sand and Deep Purple are not labeled as accents at all. They handle the background, highlights, text and contrast.